**New to message threads: where's the endpoint to fetch or delete one, do they cost extra, and which platforms have them?**

No such endpoint exists. Message threads (beta, header `message-threads-2026-08-12`) offer no API for listing, reading or deleting a thread. You use them through the `thread` parameter on Messages API requests, and the API deletes a thread no more than 1 hour after its last use. Keep your own copy of the conversation if you need to read it.

Pricing and rate limits are the same with or without a thread. The benefit is smaller requests and a lower, steadier time to first token.

Threads are offered on the Claude API, Claude Platform on AWS, Claude Models on Google Cloud (Anthropic managed), and Claude in Microsoft Foundry.